**Setup tokens** is where an Owner creates and revokes the tokens used to run setup for a Claude Enterprise MCP tunnel. When you replace a certificate authority (CA) that the setup component created, hold on to your token until the tool-call test passes. After that, have an Owner revoke every setup token that you got for this replacement, skipping any that is already revoked. Helm installs need one more action: delete any `tunnel-setup` Secret, the Secret that held the token.